The `activity_types[]` parameter of the Compliance API Activity Feed filters results by activity type. Setting it to `org_security_control_attestation_updated` limits the response to Security posture activities. In the cURL request below, `created_at.gte` fixes the earliest `created_at` to read, and `order=asc` puts the oldest activities first.

```bash
curl --fail-with-body -sS -G \
  "https://api.anthropic.com/v1/compliance/activities" \
  -H "x-api-key: $ANTHROPIC_COMPLIANCE_ACCESS_KEY" \
  -H "anthropic-version: 2026-10-21" \
  --data-urlencode "activity_types[]=org_security_control_attestation_updated" \
  --data-urlencode "created_at.gte=2026-10-20T00:00:00Z" \
  --data-urlencode "order=asc" \
  --data-urlencode "limit=5000"
```